**What to send Claude Support about a connector problem**

The details that Support needs depend on where a Claude connector broke. If the connection is in place and a single tool fails, there's no reference ID to look for; report which connector, which tool, and when. If the failure came during authentication with the outside service, give the connector's name plus the time and timezone, and copy the most recent identifier from the error, which is the `ofid_` reference.